Ingrid administers a company's internal automation platform. To catch surprises from Model Context Protocol (MCP) servers, she stores a snapshot of each tool's output structure and compares it by hand after every update, then guesses whether a difference will break anything downstream.

Her homemade routine mirrors what the MCP Core Primitives Working Group is tackling under tool result stability. The work has three parts: defining what stability means for a result type, giving that type an identity that clients can compare and pin, and settling how compatible and breaking schema changes are classified and signalled. None of this was a finished feature in the group's charter of 2026-11-11, which gave the item's status as "Problem statement seeking feedback". Ingrid's snapshots would make useful feedback. David Soria Parra champions the item, and proposals are developed in the `modelcontextprotocol/core-primitives-wg` repository.